**Q: I've already done caching and batching on my Claude API agent. There are a lot of model and `effort` combinations left. Is there a systematic way to find the cheapest one that's still good enough?**

Walk down a ladder with your eval running at each step. `effort` is the parameter that scales thinking and tool-use tokens without changing the model.

1. Start on your baseline model and lower `effort` one level at a time.
2. If the eval still passes at `low`, drop one model tier.
3. Reset `effort` to `high` and repeat.

Keep the cheapest combination that clears your quality bar. The Claude Cookbook's cost optimization guide (August 9, 2026) required 10/10 and ran two trials per step. Its Opus model passed at `high`, `medium` and `low`. Its Sonnet model passed at `high` and `medium`, then scored 9/10 and 8/10 at `low`.